Every week, the maintainer of a game server admin bot adds another entry to a list of forbidden commands, each time after spotting one she hadn't thought of. The shell runs directly on the host machine.

For the Claude API's bash tool (`bash_20250124`), where the application executes the commands Claude requests, validation should work the other way around. An allowlist names the permitted commands and refuses the rest, whereas a blocklist misses any command it didn't anticipate. A Python allowlist can be as small as this:

```python
ALLOWED_COMMANDS = {"ls", "cat", "echo", "pwd", "grep", "find", "wc", "head", "tail"}
```

Switching lists is only part of the fix. A check like this is a tripwire for obvious mistakes, not an enforcement boundary. The real control is isolation, so the bot's entire bash session should run inside a container or a virtual machine.